Suppose an agent must research a question across many steps, keep working for several hours, and hand back a completed spreadsheet. That is long-horizon agentic work with demanding reasoning, and the Claude model built for it is Claude Fable 5.2. The choice affects the bill: where Claude Opus 5.6 charges $4 for input and $20 for output per million tokens, Claude Fable 5.2 charges twice that, $8 and $40.